Checking consent comes before writing in Claude Academy's nonprofit example of a year-end campaign. A parent is featured in the story that the appeal tells, so Claude first checks that the parent agreed to share it. Once that check is done, Claude produces a draft that sounds like the organization itself. Both steps take place in Claude Cowork.